Each Monday, Marcus re-explains his protein-folding project to Claude from scratch, skims a pile of preprints by hand, and wonders whether the latest model release would do his tasks any better. He would like a course that leaves him with working tools.

In AI Fluency for Scientists (beta), a Claude Academy course, learners build three things. The first is a workspace where Claude already knows their research, so they stop explaining it. The second is an agent that finds the new papers in their field and reports to them every week. The third is a five-task benchmark that shows whether a new model is better at their own work. Marcus would come away with one build for each of his Monday chores.